Which half of the request was rejected? That question decides the next move for a developer of a cycling retailer's warranty-lookup tool, whose attempt to link a bucket to a Claude workspace failed as a duplicate.

The call is the Admin API attach request for External Storage (customer-owned storage in Enterprise Frontier Safeguards, beta), and the failed check is `already_registered`.

If it failed for `safeguards_storage` on Amazon S3, the fix matches the one for activation. Where another organization has used the AWS account, check that the setup file was deployed for this bucket and call activate again. If that fails, or no other organization has used the account, register a new bucket name with its own key and roles.

If it failed for `transcripts_storage`, contact the Anthropic account team. An error saying that storage can't be attached for transcripts yet goes to the account team as well.